**A half-finished job can't be seen from another desk**

Before leaving for vacation, Ben started linking his recipe app's Google Cloud project in Anthropic's Verification Portal and messaged a fellow admin: "It's in there, just pick it up where I stopped." She signed in from her own laptop and found the project shown as not linked, with no trace of his work.

Nothing was lost or broken. Until verification succeeds, an attempt to link a cloud account is saved only in the browser of the admin who began it. Every other admin sees the account as not linked during that time.

Ben's progress therefore lives in Ben's browser. There he can open the account from the **Linked accounts** page and click **Continue verification** if the status is **Waiting for verification**, or **Retry verification** if it is **Verification failed**.